**Q: I was going to give the whole FP&A team Can edit on our Claude project so nobody gets blocked. Any reason not to?**

Yes. Editors of a Claude project can also change who has access to it, so reserve Can edit for whoever owns the files, such as the template and account mapping, and give Can view to everyone else. Viewing is not a way to hide content: everyone you share the project with can open its files, so keep out payroll detail and anything else those people shouldn't see. Check your plan as well, because sharing a project needs a Team or Enterprise plan.